An internal coding assistant mixes two kinds of tools: a ticket lookup that the team wrote itself and client tools whose schemas come from Anthropic. The developer attached sample inputs to the ticket lookup and now wants to do the same for every tool in the request.

The field for samples in the Claude API is `input_examples`, an optional array of example input objects on a tool definition. It works on user-defined tools, those with a `name`, `description` and `input_schema` that the developer writes, so the ticket lookup is covered. Anthropic-schema client tools are the ones declared by a date-versioned `type`, and only some of them accept `input_examples`. The developer shouldn't assume uniform support. The tool reference's "Tool definition properties" table has an `input_examples` row showing which kinds of tools take the field, and he checks it before adding samples.